While tidying the configuration of a warehouse inventory chatbot, a developer finds the string `claude-sonnet-5`, the Claude API model ID for Claude Sonnet 5. A teammate asks how such names work and what it would mean to fix the bot to one particular version. Nobody is sure, and the team wiki offers only a hand-copied list of names.

Claude Platform answers this on its "Model IDs and versioning" page, at https://platform.claude.com/docs/en/about-claude/models/model-ids-and-versions. It explains how three things work: model IDs, aliases, and pinned snapshots. The developer can read it before editing the configuration and link to it from the wiki. The ID itself can vary by platform: Claude Sonnet 5 is `anthropic.claude-sonnet-5` on Amazon Bedrock and `global.anthropic.claude-sonnet-5` on Amazon Bedrock (bedrock-runtime).